Before a team meeting, Aisha wants to pass along a quick Claude summary of a long article. She hasn't compared it with the original line by line, and she worries that forwarding it means vouching for every word.

It doesn't have to. The person using AI decides whether to stand behind what was made, and an AI diligence statement, a transparent note about AI's role, can tell readers how to approach the work. Aisha could write:

```
I asked Claude to summarize this article. Here's the summary; read it with discernment.
```

Her colleagues now know where the text came from and how to treat it. Used this way, the statement lets her choose the level of review for each task: light for a meeting handout, deeper for something she intends to fully endorse. AI Fluency is meant to keep the person in the driver's seat.